# Bug ticket: Python verdict handler crashes when a user attaches an image

**Component.** AI security server for Inference hooks (Claude Enterprise only), the HTTPS service that returns allow or deny for each governed request.

**Failing code.**

```python
def describe(block):
    if block["type"] == "attachment":
        return block["file_name"].lower() + block["text"]
    if block["type"] in ("text", "tool_use", "tool_result"):
        return block["type"]
    raise ValueError("unsupported block")
```

**Cause.** An image reaches the server as an `attachment` block whose `file_name` and `text` are both `null`. When known, `file_name` is the original name or path, `size_bytes` is the original file's size, and `text` holds content such as extracted document text, an audio transcript, or link metadata. Each of these, and `media_type`, may be `null`. The fields that always have a value are `type`, the `text` of a `text` block, and the `content` and `is_error` of a `tool_result` block. `tool_info` is never `null` either, but it exists only on `tool_use` blocks in tool call frames.

**Second defect.** The `raise` turns an unfamiliar block type into a failure. New types are forward-compatible additions that guarantee only `type`. A policy may look at their other fields, but it must not reject the request because of the type.

**Fix.**

```python
def describe(block):
    if block["type"] == "attachment":
        name = block.get("file_name") or ""
        return name.lower() + (block.get("text") or "")
    return block["type"]
```

**Rejected suggestion.** A commenter proposed decoding the image from the request. A prompt frame has no raw file bytes to decode: attachments carry metadata and any available text, and a `tool_result` shows placeholder markers where binary parts such as images were. A file's bytes can arrive only in a file frame, which is sent when **Check files** is on.